**Removing a file through the Claude API**

When a file in the Claude API is no longer needed, the way to remove it is an HTTP `DELETE` request aimed at that file's own path. The path begins with `/v1/files/` and ends with the file's ID, so a file with the ID `file_011CNha8iCJcU1wXNR6q4V8w` is addressed like this:

```
DELETE /v1/files/file_011CNha8iCJcU1wXNR6q4V8w
```

In general form the route is written `/v1/files/{file_id}`, and the endpoint behind it is named Delete File.